Fatima, a flooring installer, just won a large hotel contract, and her adhesive supplier is closing for a stretch next month. Neither shows up in her past sales.

"Seasonality is not only the calendar," says the seasonality reference for the inventory-planner skill in Anthropic's Small Business plugin. It tells Claude to ask about and record four kinds of known events:

- A big job, contract or event coming up that will draw down stock
- A planned promotion or sale
- An announced vendor price increase, which sometimes justifies buying early
- A vendor shutdown, since many suppliers close for a stretch and lead times double around it

Fatima's contract and her supplier's closure fall under the first and fourth. These are one-time adjustments applied to specific items, such as her adhesive, and they are always labeled as owner-supplied rather than computed.